**Do the Beta types stop mattering once the batch is submitted?**

*Our submitter creates a Claude message batch on the beta service. A separate Go worker later checks status and downloads output through that same beta service. I assumed the worker keeps its regular types, since the beta was only a creation setting.*

That assumption is mistaken. On `client.Beta.Messages.Batches` in the Claude Go SDK, the `Beta` types cover the later steps as well. The worker needs these replacements:

| Step | Regular type | Beta type |
|---|---|---|
| Polling | `MessageBatchGetParams` | `BetaMessageBatchGetParams` |
| Fetching results | `MessageBatchResultsParams` | `BetaMessageBatchResultsParams` |
| A successful result | `MessageBatchSucceededResult` | `BetaMessageBatchSucceededResult` |

Look closely at the type switch that reads results. Its success case should be `case anthropic.BetaMessageBatchSucceededResult:` in place of `case anthropic.MessageBatchSucceededResult:`.